**Q: Coming from engineering, I assume a troubleshooting article should start with the root cause and explain it in full. Is that how the customer-support plugin's /kb-article skill approaches it?**

It isn't. The `/kb-article` skill in Anthropic's customer-support plugin says to lead troubleshooting articles with symptoms, not causes, because customers search for what they see. When the root cause is complex, the customer-facing explanation should stay simple. The skill has two other practices for this article type, which exists to diagnose and resolve a specific problem. It says to provide multiple solutions when possible, with the most likely fix first. It also says to include a "Still having issues?" section that points the reader to support.